Producing differentiated instructional materials with AI involves both making them and judging them. Educators in the Claude Academy course "AI Fluency for pK–12 educators" practice writing context-rich prompts and evaluating the results critically, on the kinds of tasks they face every day, with high-quality outputs as the aim. The course's name for this pairing of two 4D Framework competencies is the Description-Discernment loop.